A computational chemist uses Claude Code for his simulation scripts. His main project has stalled, and he would like a structured way to rethink its direction in the same tool, without downloading and uploading files in Claude.ai.

The Scientific Problem Selection skill covers this need: it helps scientists strategically pivot when projects hit roadblocks, and it can be installed directly in Claude Code. He runs two commands in order:

```
/plugin marketplace add anthropics/life-sciences
/plugin install scientific-problem-selection@life-sciences
```

The first command adds the `anthropics/life-sciences` plugin marketplace. The second installs `scientific-problem-selection` from it, with `@life-sciences` naming where the plugin comes from. The skill is designed for any domain of research, so his chemistry work is in scope, and he can use it for just this one step of the process.